Typesetting a paper, trimming a video or pulling text out of a PDF needs no installation in a Claude Managed Agents (beta) cloud sandbox. Typesetting goes to TeX Live through `latexmk`, `xelatex` or `pdflatex`. Video and audio go to `ffmpeg`. PDF work goes to Poppler's `pdftotext` and `pdftoppm` or to `qpdf`. For images there are ImageMagick's `convert` and `identify`, and for document conversion `pandoc` and headless LibreOffice. Optical character recognition, with English language data installed, is the job of `tesseract`.